**Porting note: moving a raw-schema call from Python to TypeScript**

A team is rewriting a ticket-tagging service that uses Claude structured outputs, in which the response follows a JSON schema sent with the request. The Python version called `client.messages.create()` with `output_config` and parsed the reply itself, because the JSON comes back in the text content block:

```python
text = next(block.text for block in response.content if block.type == "text")
ticket = json.loads(text)
```

It also prepared schemas with `transform_schema()` from the `anthropic` package, which accepts a raw schema or a Pydantic model and returns the transformed schema, whereas `client.messages.parse()` sends it.

The TypeScript version wraps the schema in a helper and reads `parsed_output`:

```typescript
import { jsonSchemaOutputFormat } from "@anthropic-ai/sdk/helpers/json-schema";

const client = new Anthropic();

const response = await client.messages.parse({
  model: "claude-sonnet-5-6",
  max_tokens: 1024,
  messages: [{ role: "user", content: "Tag this ticket: I was charged twice." }],
  output_config: {
    format: jsonSchemaOutputFormat({
      type: "object",
      properties: { topic: { type: "string" }, urgent: { type: "boolean" } },
      required: ["topic", "urgent"],
      additionalProperties: false
    } as const)
  }
});
```

Since the schema is inline and ends in `as const`, `response.parsed_output` has the type `{ topic: string; urgent: boolean } | null`, so the new code handles `null`.

The `model` value must be one that supports the feature:

- Sonnet: claude-sonnet-5-6, claude-sonnet-5-5, claude-sonnet-5, claude-sonnet-4-6
- Opus: claude-opus-5-6, claude-opus-5-5, claude-opus-5, claude-opus-4-8, claude-opus-4-7, claude-opus-4-6, claude-opus-4-5-20251101
- Haiku: claude-haiku-5-5, claude-haiku-4-5-20251001
- Fable: claude-fable-5-2, claude-fable-5-1, claude-fable-5
- Mythos: claude-mythos-5-2, claude-mythos-5-1, claude-mythos-5, claude-mythos-preview